Streamable HTTP, a transport of the Model Context Protocol (MCP), gives every client request its own HTTP POST in revision 2026-07-28. All of those POSTs go to one path, the MCP endpoint, such as `https://example.com/mcp`. For each request the server picks the reply format. It can return `200 OK` with `Content-Type: application/json` and a single JSON object, or it can open a Server-Sent Events (SSE) stream, `text/event-stream`, scoped to that one request. Clients must support both formats.